**Code review: Claude Tag bundle domains in Go**

The change under review uses the Anthropic Go SDK (anthropic-sdk-go) to create and then update a domain on a Claude Tag bundle, an organization resource identified by a bundle ID. It calls the beta service `client.Beta.Organization.ClaudeTag.Bundles.Domains`.

```go
domain, err := client.Beta.Organization.ClaudeTag.Bundles.Domains.New(ctx, bundleID, newParams)
// ...
// Sends PATCH to the domain.
domain, err = client.Beta.Organization.ClaudeTag.Bundles.Domains.Update(ctx, bundleID, updateParams)
```

**The `New` call is correct.** It takes `bundleID` and an `anthropic.BetaOrganizationClaudeTagBundleDomainNewParams`, sends POST `/v1/organizations/claude_tag/bundles/{bundle_id}/domains`, and returns `*anthropic.BetaClaudeTagBundleDomain`.

**The `Update` call passes the wrong ID.** Its string argument is `domainID`. Both IDs are Go strings, so the compiler accepts the mistake. On `Domains`, `bundleID` is the positional argument only for `New` and `List`. `Get`, `Update` and `Delete` take `domainID` plus a params struct, even though their path, `/v1/organizations/claude_tag/bundles/{bundle_id}/domains/{domain_id}`, names the bundle too. The bundle's `Credentials` and `Targets` split their methods the same way, using `credentialID` and `targetID` for single items.

**The comment names the wrong verb.** `Update` sends POST to the path that `Get` reads. That holds for every `Update` among the bundle's sub-resources: `Plugins`, `Repositories`, `Credentials` and `Domains`.

```go
// Sends POST to the domain's path.
domain, err = client.Beta.Organization.ClaudeTag.Bundles.Domains.Update(ctx, domainID, updateParams)
```

**A note for the follow-up that adds removal.** Reusing the `domain` variable works for `Get` and `Update`, since both return `*anthropic.BetaClaudeTagBundleDomain`. `Delete` sends DELETE to that path and returns `*anthropic.BetaClaudeTagDeletedBundleDomain`, so its result needs a separate variable.